A math homework helper on Claude Opus 4.6 should reason at length but answer briefly, so its developer allows 10,000 tokens for reasoning and caps the response at 1,000. The Claude API rejects the request.

With extended thinking on older models (Opus 4.6 and earlier), `budget_tokens`, the thinking budget, must be less than `max_tokens`. A budget of 10000 against a `max_tokens` of 1000 breaks that rule:

```
# Wrong: budget_tokens must be < max_tokens
thinking: budget_tokens=10000, max_tokens=1000  -> Error!

# Correct
thinking: budget_tokens=10000, max_tokens=16000
```

Raising `max_tokens` to 16000 while keeping `budget_tokens` at 10000 makes the pair valid. The rule concerns those older models. On Claude Opus 5.5, `thinking: {type: "enabled", budget_tokens: N}` returns a 400 at every effort level, so the developer would omit `thinking` there after an upgrade.